**Getting a findings draft in your voice, with review priorities marked**

Reviewing a research findings draft from Claude Cowork starts with knowing which parts to check first. To get that, append "flag anything you're not confident about" to the synthesis prompt. For a draft that follows the structure and voice you prefer, give Claude something to match: place an example you like in the working folder, the folder on your machine that holds the transcripts and that Claude has access to.